An unfamiliar ID beginning with `svac_` turns up in the token report of a market-research firm. The developer compares it with the service accounts the team has made, finds no match, and wonders where it came from.

The firm gathers competitor briefs with Claude Managed Agents, which explains the entry. In the usage report of the legacy Usage and Cost API (`/v1/organizations/usage_report/messages`), usage from some Claude Managed Agents sessions is reported under an Anthropic-managed service account (`svac_...`). That account isn't listed with the service accounts that the organization creates, so a lookup against the team's own list comes back empty. This applies to some sessions, not all of them. Any script that matches report entries to known accounts should allow for an ID it can't find.

The legacy API supports Claude Console organizations and needs Admin API credentials; new integrations should use the Usage and Cost Analytics API, in beta.